**datarobot-agent-assist-simulate**

`datarobot-agent-assist-simulate` is one of the skills in DataRobot Agent Skills, a Claude marketplace plugin. It is intended for a user who wants to adversarially test, evaluate, or harden an AI agent. Two conditions frame its use: the agent is already implemented, and it has yet to be deployed. Terms that its description treats as signals include swarm simulation, attack testing, persistence testing, and evaluation criteria.